`safeAttachVideo` is an error-handling wrapper in the Zoom plugin for Claude's video-rendering guide for the Zoom Video SDK for Web. It calls `stream.attachVideo()` inside try/catch and inspects `error.type`. With `INVALID_OPERATION`, the user may have stopped video or may not be in the session, and the function returns null. With `INTERNAL_ERROR`, an SDK internal error, it waits 1000 ms and tries `attachVideo()` one more time.

```javascript
if (error.type === 'INVALID_OPERATION') {
  console.log('User video not available');
} else if (error.type === 'INTERNAL_ERROR') {
  await new Promise(r => setTimeout(r, 1000));
  return stream.attachVideo(userId, quality);
}

return null;
```